Most departments at a media group use Claude, yet the program lead still runs everything like launch week and reports session counts. Phase 3 (Scale and Monitor) of Claude Academy's rollout playbook moves her to an operating rhythm.

Her team rolls workshops out to the remaining departments and sets two cadences: a monthly champion check-in and a quarterly governance review. It stands up or formalizes an AI Enablement CoE to own the skill library and advanced capabilities. Measurement shifts from activity (WAU, sessions) to outcomes (time saved, use-case ROI), reported quarterly.

Champions, the adopters who lead their departments, curate each quarter: they surface their teams' best skills, promote winners to plugins, archive stale skills and merge duplicates. They onboard replacement champions as people rotate, and they build plugins and skills enablement into new-hire onboarding.